# Output caps in agent loops on the Claude API

An output cap limits how many tokens a model can generate in one turn. On the Claude Platform it counts as a tradeoff lever, because it exchanges intelligence for cost. Anthropic measured that exchange on an internal set of about 130 repository tasks, using a plain API agent loop, one attempt per task, and three caps: 16,384, 64,000 and 128,000 tokens. For Claude Opus 5.5 and Claude Fable 5.2, an attempt was over as soon as any turn hit the cap.

| Cap (tokens) | Claude Opus 5.5, `medium` effort | Claude Fable 5.2, `high` effort |
| --- | --- | --- |
| 16,384 | 57.6% solved | about 20% (runs of 19.5% and 21.1%) |
| 64,000 | 75.6% | 77.4% |
| 128,000 | 68.9% | 78.2% |

Each model ran at its default effort: `medium` for Opus 5.5, and `high`, the Messages API default, for Fable 5.2. Different versions of the grading code scored the two models, so the table reads most safely down each column.

Both models gained heavily from 16,384 to 64,000, and Fable 5.2 gained the most. The step to 128,000 added less than a point for Fable 5.2. Turn lengths fit that pattern: given 128,000 tokens of room, only 7 of Fable 5.2's 17,750 turns went past 64,000. Claude Fable 5.1 did so in 2 of 14,331 turns, and Opus 5.5 never did, its longest turn being about 61,000 tokens.

The Opus 5.5 drop from 75.6% to 68.9% is not an effect of the cap. Those are single runs, and neither had an attempt cut off.